**Does the SDK handle any fallback credit error by itself?**

*Experienced with the Claude API, new to this beta. I'd like to know which failure I can skip in my handler.*

The SDK retries the 529 `overloaded_error` status for you. One fallback credit error arrives with that status:

```text
fallback_credit_token: redemption temporarily unavailable
```

It signals that the credit token from the refusal can't be checked right now, and the fix is to resend the same request with the same token. If you call the API without an SDK, do that resend yourself. Either way, the token is only good for 5 minutes. The other token errors in the `fallback-credit-2026-07-01` beta are 400 `invalid_request_error` responses, each with its own fix such as correcting the request or dropping the token.